Claude's monthly recap, a summary of how a person has been using Claude, is available on the Free, Pro, Max, and Ultra plans. It works on the web, in Claude Desktop, and in Claude for iOS and Android, in all regions where Claude is offered. Team and Enterprise plans do not have it. The recap appears only when memory is turned on. The feature is also rolling out gradually, so an eligible user who does not see it yet should check back later.